**`/brainstorm`**

`/brainstorm` is a slash command in Anthropic's Product Management plugin that takes up a product idea, a problem space, or a strategic question with a thinking partner. It supports divergent ideation, assumption testing, and strategy exploration. The frameworks it draws on include How Might We, Jobs-to-be-Done, First Principles, and Opportunity Solution Trees. The plugin's README describes the role as "a sharp sparring partner" for stress-testing product thinking.